**Worked example: one shared dashboard in Claude Data**

Suppose an analyst keeps a pre-orders dashboard in Claude Data, Anthropic's product for dashboards and other output built from connected data. It holds a few stat cards and a chart, and several colleagues want to follow it. Four capabilities of the product apply.

First comes the choice of query. If the company's data team has certified a query as the one everyone should use, the analyst can build the chart on it, and the chart then carries a certified badge. Certified queries are a beta feature.

Next are appearance and speed. The dashboard can follow the company's design system, and caching lets it load faster. A refresh cadence can be set for each dashboard, so the analyst picks one for this dashboard separately from any others.

The analyst then shares it with a manager who has no access to the connectors that feed it. With live sharing, which is also in beta, the manager opens the dashboard and still finds up-to-date numbers. What the manager sees are the results of the queries the analyst approved. Running a different query with the analyst's access is not possible.

Later, the analyst notices that a stat card looks different. Tracked changes in Claude Data show who edited what, so the analyst can identify the edit and, if it was unwanted, go back to an earlier version of the dashboard.